**Listing with `types=["session.status_idle"]` before a new turn**

The argument `types=["session.status_idle"]` limits `client.beta.sessions.events.list` to the idle events of a Claude Managed Agents session. A Python client that replays history makes this call before sending a new `user.message` and marks each returned ID as seen. An idle from an earlier turn is then skipped during replay and can't end the new turn.

```python
message = {"type": "user.message", "content": [{"type": "text", "text": text}]}
for event in client.beta.sessions.events.list(session.id, types=["session.status_idle"]):
    seen.add(event.id)  # IDs that the handler skips
client.beta.sessions.events.send(session.id, events=[message])
```